**Q: Product manuals in our Claude prompt change weekly; the rules and tools hardly ever do. Can a manual update avoid wiping the cache for the stable parts?**

It can. Put the retrieved (RAG) documents in their own `system` text block after the instructions block, and give each block a prompt cache breakpoint. In the Python SDK:

```python
system = [
    {"type": "text", "text": "Always cite the manual you used.",
     "cache_control": {"type": "ephemeral"}},
    {"type": "text", "text": "[Product manuals]",
     "cache_control": {"type": "ephemeral"}},
]
```

With another breakpoint on the last tool, new manuals leave both the tools cache and the instructions cache valid. The conversation segment comes after the documents, so an update invalidates it too. For a conversation already in progress on a model with preserved thinking, send the new material in a new message, because editing earlier content can produce a 400 error when thinking blocks are sent back.